A language-school platform is choosing where to run Claude, and Google Vertex AI is the front-runner because the rest of the stack is with Google. The design calls for teachers to upload a course workbook once and for students' later requests to refer to it by an ID.

That design matches the Files API on Claude Platform, which stores an upload and lets Messages API requests cite it through a `file_id`. The Files API, however, is not available on Google Vertex AI, and it is not available on Amazon Bedrock either. Switching from one of those two clouds to the other would not bring it back.

The team should settle this before writing code. If upload-once behavior through `client.files` in the TypeScript SDK (0.119.0 or later) is essential, the workload can't be placed on Vertex AI or Bedrock.